**When a key-policy problem shows up on Claude Platform on AWS**

A key-policy problem with a customer-managed encryption key (CMEK) surfaces on Claude Platform on AWS as an error in the response to the request that attaches the key. This happens because the platform checks the key against the specific Workspace at attach time. When updating a Workspace, that request is the beta Update Workspace call, `POST /v1/organizations/workspaces/{workspace_id}`, with the key given in `external_key_id`.